**Am I right that the Zoom plugin's webhook example for usage minutes only holds its data in memory, so I shouldn't ship it unchanged?**

That's right. The webhook sample in the Zoom plugin's minutes-calculation guide (anthropics/knowledge-work-plugins) stores everything in memory, and its comment says to use a database in production:

```javascript
// In-memory storage (use database in production)
const activeSessions = new Map();
const usageRecords = [];
```

`activeSessions` is a Map of running Video SDK sessions keyed by session id. Each session entry holds its own Map of participants, keyed by `participant_id`, where every participant has a join time and a leave time. The leave time begins as `null` when the participant joins and is filled in when they leave.